Saved data vanishing from a Claude-made Home Screen widget can follow from disconnecting an app it uses or turning off the connector. For a widget fed by a scheduled task, that loss occurs if Claude listed the app in the widget as well. Disconnecting doesn't halt the task: reconnecting and opening the Claude app restores its last content. This is how custom widgets behave in Claude for iOS, where they're in beta for Pro, Max, and Ultra plans.